Following a Claude for M365 turn's trace ID in an OpenTelemetry collector can miss a model request made by a tool. If multiple tools were active and the add-in could not attribute the request to one of them, it sends a parentless span under a separate trace ID. Otherwise the request nests beneath the originating tool call's `agent.tool_execution` span. In PowerPoint, look under `delegate_slides`, the call that builds several slides at once, for slide workers' requests and visual checks, because a worker's own tool spans don't parent them. The span type is `agent.subagent_stream`.